**Q: I use Claude Code daily and just linked my banks in Personal Finance. Can I pull my transactions from there, or set up a scheduled task that summarizes my spending each week?**

Neither works. Claude can't use accounts linked through Personal Finance in scheduled tasks, Cowork tasks, or Claude Code, and it may not be able to use them in a project either. To ask about your spending, type the question on the Personal Finance page or ask in a regular chat; if Claude doesn't use your accounts, you can start a new chat outside of a project. Personal Finance is in beta on Pro, Max, and Ultra plans in the US only.